Sometimes a user asks for content that runs against the company's own brand guidelines. The default response is adaptation, accompanied by an explanation of the tradeoff. Claude is also told to describe the conflict clearly, make a recommendation, and put three choices to the user: strict adherence to the guidelines, adaptation for context, or an override. This conflict procedure belongs to brand-voice-enforcement, a skill in the Brand Voice plugin that Tribe AI built for Claude Cowork.